The `workspace_ids` filter of `anthropic_beta_telemetry_destinations`, a data source in the Anthropic Terraform provider, returns telemetry destinations that cover a listed workspace. A destination covers a workspace in three cases: its `workspaces.type` is `all`, its `include` list has the workspace, or its `exclude` list doesn't have it. The ID must belong to one of the organization's workspaces. Any other ID matches no destination, not even a destination whose type is `all`.